**Q: After an update, my Zoom Video SDK Flutter app started behaving inconsistently. I figure the session token must have expired. Am I on the right track?**

Probably not, going by the Zoom plugin's Video SDK Flutter preflight runbook in the anthropics/knowledge-work-plugins repository. Its fast decision tree ties inconsistent behavior after an update to a version mismatch between the wrapper and the native SDK. An invalid or expired token is listed under a different symptom, a join that fails immediately.

Compare the wrapper version with the native SDK version in your updated build. The runbook tries to catch this earlier as well: it says to re-check SDK version compatibility before deployment updates, and it warns that SDK/API names can drift by version.